During code review, Fatima finds that her teammate's Model Context Protocol (MCP) client carefully checks data from a prototype add-on but accepts values from an official, finished one as they arrive. His comment says the finished one was reviewed, so its data is safe.

The stage of an extension does not justify that. SEP-3392 (Extension Lifecycle, created 2026-09-25) uses the stages Experimental, Beta and Stable to decide which protocol changes are allowed, who approves them and what stability implementers can expect. On incoming data it makes no distinction: implementers at every stage SHOULD treat extension data received from a peer as untrusted, as SEP-2133, the earlier SEP on extensions, requires.

Fatima asks him to handle data from the Stable extension as untrusted too. The guidance covers any peer, so it also holds for a server receiving extension data from a client.